Four engineers at a retailer all edit the same enormous prompt, which asks one AI call to weigh several separate considerations about each product listing. Whenever one engineer improves her part, someone else's part gets worse.

Their manager could look at parallel workflows, in which multiple agents work on independent tasks at the same time and their results are merged. Anthropic says in its March 2026 article "Common workflow patterns for AI agents—and when to use them" that this pattern enables separation of concerns: different engineers can own and optimize individual agents independently without their work interfering with each other.

Anthropic adds a point about quality. For complex tasks, handling each consideration with a separate AI call often outperforms trying to juggle everything in one call. The team could give each engineer one agent, provided the considerations are independent and there is a strategy for aggregating results.